A backend developer who lives in terminal multiplexers has a ritual for each new feature. He makes a separate checkout, opens a new multiplexer session, changes directory, and finally starts Claude Code.

The Claude Code CLI folds those steps into one command. The `--worktree` flag (short form `-w`) starts Claude in an isolated git worktree, and `--tmux` creates a tmux session for that worktree:

```bash
claude -w feature-auth --tmux
```

The `--tmux` flag requires `--worktree`, so it can't be used alone. When iTerm2 native panes are available, Claude Code uses them. This developer prefers traditional tmux, so he passes the `classic` value with an equals sign:

```bash
claude -w feature-auth --tmux=classic
```